**First project with web fetch. Users paste links to very long articles. What happens if I only want part of that loaded into Claude's context?**

Give the tool a `max_content_tokens` value. Fetched text beyond that amount is truncated, which keeps token usage under control on large documents. With the Python SDK:

```python
client = anthropic.Anthropic()

response = client.messages.create(
    model="claude-opus-5-6",
    max_tokens=4096,
    messages=[{"role": "user", "content": "Summarize https://example.com/article"}],
    tools=[{
        "type": "web_fetch_20250910",
        "name": "web_fetch",
        "max_content_tokens": 100000,
    }],
)
```

Two limits apply. The cap is approximate, so the input tokens actually used can differ by a small amount. It also covers text only: binary content such as a PDF isn't limited by it.